**Can I put a Fable or Mythos model behind an agent that I configure in the Claude Console, and if so which versions?**

You can. The Console's builder for Claude Managed Agents supports seven models from those two families. The three Fable models are `claude-fable-5-2`, `claude-fable-5-1` and `claude-fable-5`. The four Mythos models are `claude-mythos-5-2`, `claude-mythos-5-1`, `claude-mythos-5` and `claude-mythos-preview`. You select the model in the builder's Model and system prompt group, the same place where you would pick a supported Opus, Sonnet or Haiku model. The Console agent builder is in beta on every model, Fable and Mythos included.